Monthly recaps and the Personal Finance dashboard are treated differently in a Claude data export, which is the downloadable copy of a user's account data. Saved monthly recaps are included, although some exceptions apply. The saved Personal Finance dashboard is not yet included, so a user who requests an export will not find it among the downloaded data.